# Attachment points: which request method carries which Claude API feature in Java

In the Anthropic Java SDK, a feature usually reaches a message request through one particular builder method. The table lists five features by that method. Beta rows are sent with `client.beta().messages()` and non-beta rows with `client.messages()`.

| Request method | What it receives | Feature | Endpoint |
|---|---|---|---|
| `.userProfileId(id)` | a profile id | User profiles | non-beta |
| `.diagnostics(...)` | `DiagnosticsParam` | Cache diagnostics | non-beta |
| `.outputConfig(...)` | `BetaOutputConfig` | Task budgets | beta |
| `.contextManagement(...)` | `BetaContextManagementConfig` | Context editing | beta |
| `.addMcpServer(...)` and `.addTool(...)` | a server and a `BetaMcpToolset` | MCP connector | beta |

The profile id comes from a separate service. `client.userProfiles()` provides `create(...)`, `retrieve(id)` and `list()`, and the returned id is placed on `MessageCreateParams`.

Cache diagnostics change between turns. Turn one sends `DiagnosticsParam.builder().previousMessageId((String) null).build()`, where the cast removes an ambiguity in the call. Later turns send `.previousMessageId(previous.id())`, with `previous` being the earlier message. `CacheControlEphemeral` marks the cached block.

A task budget sits one level down from the request: `BetaOutputConfig.builder().taskBudget(...)` holds the `BetaTokenTaskBudget`.

Context editing also nests. Its configuration is started with `BetaContextManagementConfig.builder()`, and the edit strategy is either `BetaClearToolUses20250919Edit` or `BetaClearThinking20251015Edit`.

The MCP connector is the one row with two methods. `BetaMcpToolset.builder().mcpServerName(...).build()` is the argument to `.addTool(...)`, and it travels on the same request as `.addMcpServer(...)`.